**How do I open a draft PR from a Claude Code cloud session?**

*I see Create PR on the card but no draft option. Also, do I have to write the PR description myself?*

You don't. Clicking **Create PR** on the **Changes** card, in the panel beside the chat, makes Claude Code create the pull request with a generated title and description.

The draft option is behind a right-click and takes two actions. Right-click **Create PR** and select **Create draft PR**. That selection only changes what the button does. Then click the button to actually open the draft pull request. If the **Changes** card is out of view, show the panel again first with **Activity panel** or **Show session rail** in the title bar.